Which of an agent's actions is my program responsible for? A craft brewery's developer asks this about a batch-planning agent that uses the agent toolset, an outside MCP server, and a "read fermenter temperature" function that lives in the brewery's Rust service.

Claude Managed Agents (beta) separates these in the event stream of the Rust SDK. Each call arrives as one of three variants of `BetaManagedAgentsStreamSessionEvents`:

- `AgentToolUse`: the client responds only if the call is paused, meaning its `evaluated_permission` is `Ask`.
- `AgentMcpToolUse`: the same rule applies to calls to an MCP server's tools.
- `AgentCustomToolUse`: the client executes the tool and returns the output.

The temperature function is the third kind. When its call is allowed, the service runs it and sends `BetaManagedAgentsEventParams::user_custom_tool_result(id, output)`, where `id` is the call's `id`. Paused calls are answered with `user_tool_confirmation`. For the first two kinds the client never executes anything.